A base64 source is the only kind of PDF source that Amazon Bedrock accepts for Claude. It places the encoded file directly in the request. The rule is the same in the Messages API and in Managed Agents, and PDF support on Amazon Bedrock extends to all models. In a Messages API request written in Python, with the encoded string stored in `pdf_data`, the content block is:

```python
{
    "type": "document",
    "source": {
        "type": "base64",
        "media_type": "application/pdf",
        "data": pdf_data,
    },
}
```